User management in the Admin API launched in beta on July 14, 2026, for all Claude Enterprise (claude.ai) organizations. For members, it covered listing them, looking them up by email address, changing a role, and removing them. For invites, it covered sending and withdrawing. Groups and their membership could be managed, and custom roles could be read.